**Q: I'm building the staff portal for the commerce-agents merchant agent on Managed Agents. How does the agent put cards and previews on screen, and whose code draws them?**

It calls presentation tools, which are custom tools that your portal executes. The manifest in anthropics/commerce-agents declares four of them: `present_metrics`, `present_digest`, `present_change_preview` and `present_suggestions`. The agent uses `present_change_preview` to preview a staged change, a proposal that has not yet altered anything live.

These four are separate from the 18 merchant tools on the `merchant` MCP server. A call reaches your portal as an `agent.custom_tool_use` event, and the portal renders it and replies with `user.custom_tool_result`.